**We're adding CI coverage for a gateway that serves several Claude models. Is there a setting that makes history tampering fail loudly, whichever model the test calls?**

Set `prefix_mismatch_behavior` to `"error"` in your test requests. That value gives the prefix-check error on every model with preserved thinking, such as Claude Opus 5.6, Claude Sonnet 5.5, and Claude Haiku 5.5. The prefix check is how the Claude API catches thinking that became invalid because the system prompt, tools, or an earlier message changed.

Run multi-turn conversations through the gateway with that setting. Include cases that rewriting code can break, such as a `role: "system"` message inside `messages` and thinking blocks whose text is empty. Confirm too that the error reaches the caller instead of being hidden.